**Q: As I understand it, free credits sit outside spending limits. So the API usage covered by my Claude Team plan's monthly credits shouldn't touch our cap, correct?**

That's mistaken. Claude Max, Ultra, and Team plans include monthly Claude API credits, which go to the Claude Console organization you link to the plan. Anything those credits pay for still counts toward that organization's monthly spend cap, because the credits leave rate limits and spend limits working as they did before.

The two also follow separate calendars. Spend caps reset on the first day of every calendar month, while the credits refresh on your plan's billing cycle, or monthly if you're on an annual plan. With a cycle that starts on the 17th, new credits arrive more than two weeks after the cap has reset.